History that could not be searched is no evidence that a defect is new. For that reason a nonconformance report (NCR) whose `recurrence` is `no_searchable_history` is never treated as `first_occurrence`, and the gap in history gets stated outright. A second case arises when that value appears together with `prior_ncrs_found` above zero: the output then has to report that earlier NCRs exist while making clear that nobody can judge whether a fix held. These duties fall on the `root-cause-capa` skill under the NCR contract of the claude-for-manufacturing plugin in anthropics/claude-plugins-official.